**`tool_choice` type `tool` on Claude Haiku 5.5**

The `tool` type of the `tool_choice` parameter forces a call to one tool, identified by its `name`. It works in the Claude Messages API on models that accept forced calls, and Claude Haiku 5.5 (`claude-haiku-5-5`) is one of them. The value below forces a call to `get_weather`. On models that reject forced calls, including Claude Opus 5.6, the same value returns a 400 error.

```json
{
  "tool_choice": { "type": "tool", "name": "get_weather" }
}
```